A `break` statement inside the `for await` loop and a call to `stream.controller.abort()` are the two ways to cancel a Claude API stream in the Anthropic TypeScript SDK. Both apply to a stream returned by `client.messages.create()` with `stream: true`. This example cancels with `break` after five events:

```typescript
const client = new Anthropic();

const stream = await client.messages.create({
  max_tokens: 1024,
  messages: [{ role: "user", content: "Hello, Claude" }],
  model: "claude-opus-5-6",
  stream: true
});

let count = 0;
for await (const messageStreamEvent of stream) {
  console.log(messageStreamEvent.type);
  count += 1;
  if (count === 5) break;
}
```